Onboarding packs eat up a large part of an HR coordinator's month. Each one means reading the hiring manager's emails, finding free slots on the calendar, pulling the right policy documents from a shared drive and writing a first-week schedule. No single step is hard, but there are many of them and they run across several tools.

This shape of job suits Claude Cowork, the mode in the Claude desktop app where Claude works on tasks alongside the user. Cowork is built for multi-step, longer-running work: tasks that span several tools, take a while to complete and end in a real artifact. It is designed to handle that whole arc end-to-end. The coordinator connects her email, calendar and drive, points Cowork at a folder and describes the finished pack. Claude works through the steps and saves the deliverable in that folder.